An engineer who spent a year building a subtitle-translation tool on Claude's messages endpoint never had to tell the SDK's text-block class that it held text. When he joined a team using Claude Managed Agents (beta) on older SDK versions, he found that label spelled out everywhere and wrote small wrapper functions to hide it.

The SDK versions for API version `2026-10-21` make that part of the wrappers unnecessary. A required `type` field with only one possible value now works the way each SDK's `TextBlockParam` already did:

- Java SDK v3: the field is a `JsonValue` that the builder fills in.
- PHP SDK: the property is a string whose default is the one value, like `Anthropic\Messages\TextBlockParam`.
- Ruby SDK v2: the field is declared as a constant, like `Anthropic::TextBlockParam`.

The JSON sent and read stays the same. Optional `type` fields keep their enums, and PHP arrays and Ruby hashes still need an explicit `type`.